**Resumable Messages: status and beta header**

Resumable Messages is a Claude Platform feature in beta. A request uses it with the beta header `resumption-2026-10-08`. Once a request enables Resumable Messages, the troubleshooting fixes written for this feature take priority. If the page for another feature gives steps for the same stop, the Resumable Messages fix replaces those steps for that request.